**Can I reach our organization's Claude Code managed settings programmatically from Rust? I don't know what the resource is called.**

Yes. The Anthropic Rust SDK exposes them in its beta namespace at `client.beta().organization().claude_code().managed_settings()`. The methods you call sit on three sub-resources below that: `configuration()`, `rbac_groups()` and `rbac_group_default()`.

Their endpoints all begin with `/v1/organizations/claude_code/managed_settings/`, followed by a segment that matches the sub-resource name: `configuration`, `rbac_groups` or `rbac_group_default`. `configuration()` and `rbac_group_default()` each have `retrieve` and `update`, while `rbac_groups()`, which can address a single group by `{rbac_group_id}`, has `retrieve`, `list`, `delete` and `set`.